Tomás, a mobile developer, has used Claude Code with his claude.ai login for months. After IT rolled out a new configuration to his laptop, every request fails, though he never signed out:

```
Not signed in to the Cloud gateway — run /login.
```

His employer now uses Claude apps gateway, a service the organization runs that signs developers in through the company's identity provider. The machine's managed settings set `forceLoginMethod: "gateway"` or `forceLoginGatewayUrl`, and either one makes Claude Code require a gateway sign-in for the session. Tomás's session has none. His leftover claude.ai login doesn't satisfy the requirement, which is why he appears logged in and still gets refused.

To get working again, he runs `/login` in Claude Code and completes the gateway sign-in.